# Inquiries and Scheduling Threads Compared

The inbox-manager skill in Anthropic's Small Business plugin treats two kinds of email differently even though both can involve meeting times. An inbound inquiry is handed to another skill, while a scheduling thread is not.

| | Inbound inquiry | Scheduling thread |
|---|---|---|
| What arrives | A web form notification, an inquiry, or a "do you handle…" question from a stranger | A meeting request, calendar back-and-forth, or an agenda for something already booked |
| Who works on it | The `speed-to-lead` skill | inbox-manager itself, with no handoff |
| What is produced | A qualified lead, an instant reply with real meeting times, and a flag to a human for hot leads | A reply drafted per `reply_drafting.md`, naming any calendar conflict |
| What Claude must not do | Send the reply without the owner's approval | Book, accept or decline anything |

In both columns the owner keeps the final action. An inquiry that has been handed off is still draft-only: `speed-to-lead` never sends on its own, and the reply waits for the owner's yes like every other draft that starts in this inbox. The skill puts it this way: "The handoff moves the qualifying work, not the send permission." For scheduling, Claude is instructed to tell the owner that the reply is drafted and waiting.

The right-hand column applies only to real scheduling. A message asking "Can we do Thursday at 2" belongs there. One reporting "We finished Thursday" contains a date but arranges nothing, so it does not count as a scheduling thread.